**Q: We're replacing the GitHub token used by a repo mounted in a Claude Managed Agents session. I assume that means starting a new session?**

A new session isn't needed, because the token can be rotated on the existing one. The mounted repository is a session resource with its own ID, and the Go SDK's beta method `client.Beta.Sessions.Resources.Update` changes its `AuthorizationToken`. List the resources first to get the ID:

```go
listed, err := client.Beta.Sessions.Resources.List(ctx, session.ID, anthropic.BetaSessionResourceListParams{})
if err != nil {
    panic(err)
}
repoResourceID := listed.Data[0].ID

_, err = client.Beta.Sessions.Resources.Update(ctx, repoResourceID, anthropic.BetaSessionResourceUpdateParams{
    SessionID:          session.ID,
    AuthorizationToken: "ghp_your_new_github_token",
})
if err != nil {
    panic(err)
}
```

Argument placement differs between the two calls. `List` takes the session ID positionally, while `Update` takes the resource ID positionally and expects the session ID in the params as `SessionID`. The new token is a plain string.